Fast mode trades a higher price for speed on Claude Opus 5.5. It delivers faster output from the model and is billed at premium pricing. For reference, the base rates of Claude Opus 5.5 (`claude-opus-5-5` on the Claude API) are $4 per million input tokens and $20 per million output tokens. Claude Opus 5.5 is a legacy model that is still available, and Claude Opus 5.6 is the current Opus model.